The builder pattern appears in two of Anthropic's official Claude API clients. One pairs builders with value objects: that is the PHP SDK, distributed through Packagist as `anthropic-ai/sdk` and currently at `1.25.0`. The other pairs builders with `CompletableFuture` for asynchronous calls: that is the Java SDK, `com.anthropic:anthropic-java`, currently at `3.27.0`.